A newly hired buyer is learning how sourcing runs at his plant and asks his supervisor at which points the process will wait for him. He does not want to miss a step that is his to take.

In the `supplier-quote-request` skill from Claude for Manufacturing, two steps are marked as gates, points where the work stops until a person acts.

1. **Releasing the package.** After Claude has assembled the RFQ (request for quote) package, listed what is missing and named candidate suppliers, the buyer releases it.
2. **Sending the emails.** Claude writes one email draft per supplier, and the buyer sends them. The skill states, "Nothing is sent here."

If he is asking three suppliers, he should expect three drafts, each waiting for him. The gates follow the skill's rule that nothing goes to a supplier except by the buyer.